Removing a parameter that errors on the target model is not optional, while a rewording that lifted the eval score may be a matter of preference. A reviewer of a tuned Claude-powered app has to tell these apart in order to keep some edits and drop others. For that purpose, `/claude-api hillclimb` lists every applied change in its final report with the one-sentence reason recorded in that round's `change.md`, then labels fixes for broken behavior `[REQUIRED]` and declinable score improvements `[TUNE]`.